**I'm never sure how to word these requests. What would I type to have Claude put something into MagicSchool?**

Plain sentences are what the MagicSchool Connector's listing on the Claude marketplace (under the name MagicSchool AI) shows, with an example prompt for each of three uses. For saving teaching content, it offers "Save this lesson plan to my MagicSchool Resource Library." For creating reusable classroom resources, the example is "Turn this activity into a MagicSchool resource I can edit and use later." For importing planning materials, it suggests "Save these unit planning notes to MagicSchool so I can reuse them with my class." Each of these sends new content into MagicSchool, and your organization needs to have enabled the connector first.